Every fingerprint that the Claude API stores for cache diagnostics (its tool for comparing consecutive requests after a prompt cache miss) is filed under the `id` of the response to that request. Pointing the API at the right fingerprint therefore means handing that response `id` back. In practice, keep the `id` from each reply and send it on the following request. The field that receives it is `previous_message_id`, inside the request's `diagnostics` object. Only the first turn differs: it has no earlier response, so it sends `null` there.